Only one of the three accessors for Workload Identity Federation management changes between Anthropic's Python and TypeScript SDKs. Federation issuers, which register OIDC providers, are at `client.organization.federation.issuers` in either language. Federation rules, which let matching JWTs mint tokens, are at `client.organization.federation.rules` in either language too. The difference is in service accounts, the non-human identities that federated tokens act as: Python writes the name with an underscore as `client.organization.service_accounts`, and TypeScript writes it in camel case as `client.organization.serviceAccounts`.